**Q: My Anthropic webhook endpoint only hears about the Claude Managed Agents sessions that my own app started, correct?**

A: That's mistaken. A workspace webhook fires for every session in the workspace, so if other agents, scripts or teammates share it, each of their `session.status_idled` events hits your endpoint too. The Slack bridge in Anthropic's claude-quickstarts repository calls for retrieving and filtering first: call `sessions.retrieve(id)`, check for the `slack_channel` metadata key that the bridge sets on its own sessions, and return 204 if the key is absent. This has to happen before `events.list()` or any other work. Otherwise unrelated sessions throw 404 deeper in the handler.